`anthropicAws` is the value of the `inferenceProvider` setting that selects Claude Platform on AWS in Claude Desktop. It applies to organizations that run Claude Desktop on third-party (3P), where inference goes through a provider that the organization configures. Anthropic's changelog entry of December 10, 2026 gives this as the starting step: set `inferenceProvider` to `anthropicAws`. The value needs Claude Desktop version 19.9903.0 or later.